`client.beta().organization().invites()` handles organization invites in the beta part of the Anthropic Rust SDK. Its `create(InviteCreateParams)` method calls `POST /v1/organizations/invites`, and `retrieve(InviteRetrieveParams)` calls `GET /v1/organizations/invites/{invite_id}`. Each of those two returns one `BetaOrganizationInvite` when awaited. For the collection, `list(InviteListParams)` calls `GET /v1/organizations/invites` and returns `Page<BetaOrganizationInvite>`.

```rust
// params is an InviteCreateParams; returns BetaOrganizationInvite
client.beta().organization().invites().create(params).await
```